**Q: I'm wiring up a small dashboard of Cowork admin changes. What are the basic events for Cowork on/off, the agent, and the telemetry export?**

The Claude Compliance API has five activity types for those:

- `org_cowork_enabled` and `org_cowork_disabled` record Cowork itself being enabled or disabled for the organization.
- `org_cowork_agent_enabled` and `org_cowork_agent_disabled` record the same for the Cowork Agent.
- `org_cowork_otlp_settings_updated` records an update to the organization's Cowork OpenTelemetry monitoring export settings.

The Cowork pair and the Cowork Agent pair are distinct types, so your dashboard should request both. All five are valid values for `activity_types[]` on `GET /v1/compliance/activities`.